Claude Platform on AWS, at its launch on May 11, 2026, made these available through native AWS endpoints:

- the full Messages API
- the Files API
- the Message Batches API
- Claude Managed Agents
- Agent Skills
- code execution
- tool use

The service runs on Anthropic-managed infrastructure that is accessible through AWS, and it uses AWS billing and IAM authentication.